An untouched project and a partly emptied project can both follow a failed deletion in claude.ai's new projects experience. The project is untouched when one of its sessions blocks the request, which produces 409 Conflict. It can be partly emptied when the response is a 429 or a 503 without an error code, because either one can come after some sessions are gone. Both outcomes belong to Delete project, a Compliance API endpoint limited to Claude Enterprise organizations.